**What will look different on migration day when Claude Enterprise drops Standard and Premium seats?**

Three things change when Anthropic converts the seats. First, the seat type label switches: seats marked Standard or Premium are relabeled Claude Enterprise. Second, billing line items adopt the new Claude Enterprise seat name, so whoever reviews your bills will see different wording. Third, your SCIM group mapping labels may have to be updated. SCIM is the mechanism that provisions users from your identity provider, so this third item concerns organizations that use it with group mappings. Those admins should look at the mappings once the seats have flipped and confirm that they point to the new seat type.